AI Fluency for students, a Claude Academy course, is copyright 2025 Rick Dakan, Joseph Feller, and Anthropic. It is released under the CC BY-NC-SA 4.0 license. The work was supported in part by the Higher Education Authority (Ireland) through the National Forum for the Enhancement of Teaching and Learning.